Every new hire at Tomás's fintech startup gets an onboarding checklist, and one line reads "turn on our internal code-review plugin in Claude Code." People skip it, and Tomás finds out weeks later when their pull requests miss the team's conventions.

Claude Code lets an administrator force-enable plugins for the organization through managed settings. Tomás can have the plugin enabled by policy instead of depending on each developer to remember a step. Force-enabling also interacts with another managed control: when an administrator limits hooks (shell commands that run at points in Claude Code's lifecycle), hooks from force-enabled plugins are among those still permitted, together with hooks from managed settings. Because an enabled plugin can run code with each user's privileges, Tomás should read its `hooks/hooks.json`, `.mcp.json` and `bin/` files before requiring it for everyone.